**Where the handwork goes: building requests and reading responses in a terminal**

A general-purpose HTTP client such as `curl` leaves several chores to the person typing. The `ant` CLI, the Claude API's command-line tool, takes them over. It maps each API resource to a subcommand and adds output formatting, response filtering, and input from YAML or JSON files. Four chores show the difference.

*Composing the body.* With `curl`, the developer writes JSON by hand. `ant` assembles the request body from typed flags, or from YAML supplied on stdin (standard input).

*Getting a file into a request.* Suppose a string field should hold the text of a file on disk. In `ant`, the developer writes an `@path` reference, meaning an at sign followed by the file's path, and the CLI inlines that file's contents into the string field.

*Picking values out of the reply.* A `curl` pipeline often ends in `jq`, a separate program for querying JSON. `ant` has a query of its own, `--transform`, which extracts fields from the response. Because it is built in, the extra tool is unnecessary.

*Walking through long lists.* Pagination means returning a list in successive pieces. `ant` paginates list endpoints automatically.

Two of these features act on the way in, shaping what is sent: typed flags or YAML, and `@path`. The other two act on the way out, shaping what is received: `--transform` and automatic pagination.